**Two addresses for Claude in Amazon Bedrock: which one for a new app?**

An engineer at a recipe startup is sketching a brand-new meal-planning app on AWS. He followed a walkthrough that reached Claude at one web address, then saw a colleague's notes mention a different one, and now he doesn't know which to build on.

Amazon Bedrock gives code two web addresses for reaching Claude, called endpoints. They are named bedrock-mantle and bedrock-runtime. Because his app is new, he should consider bedrock-runtime first. There are two reasons: AWS recommends it for most new apps, and some Claude models are available only there.

The walkthrough he followed used Python's `AnthropicBedrockMantle` client and the policy AmazonBedrockMantleInferenceAccess, a setup that gets a first reply through bedrock-mantle. A working first reply there doesn't settle the choice for his app, so he weighs bedrock-runtime before committing.